The new Claude experience combines chat and Claude Cowork. Its message box shows neither a "Chat" nor a "Cowork" option: the user describes a task in any conversation and Claude takes it from there. Pro, Max, and Ultra plans have it. On Team and Enterprise plans, it is available where "Chat and Cowork unified" is turned on.